# Questions and Answers on the mcp-builder Skill

**What is mcp-builder, and when does it apply?**
It is a skill in Anthropic's `anthropics/skills` GitHub repository, stored at `skills/mcp-builder/SKILL.md`. It guides the creation of high-quality MCP (Model Context Protocol) servers, through which LLMs reach external services using well-designed tools. It applies when a server integrates external APIs or services, in Node/TypeScript with the MCP SDK or in Python with FastMCP.

**How does it tell Claude to read the MCP specification?**
Claude is to begin at `https://modelcontextprotocol.io/sitemap.xml` to locate relevant pages. Adding a `.md` suffix to a page fetches it as markdown, as in `https://modelcontextprotocol.io/specification/draft.md`.

**Which specification pages matter most?**
The skill lists three groups: the overview and architecture; the transport mechanisms, namely streamable HTTP and stdio; and the tool, resource and prompt definitions.

**Which of those transports does it recommend?**
Local servers should use stdio. Remote servers should use streamable HTTP with stateless JSON, which the skill describes as "simpler to scale and maintain, as opposed to stateful sessions and streaming responses."

**What is Claude told to do when a project is on v1 of the TypeScript SDK?**
It should mention the situation a single time, in one or two sentences. The message covers that v2 (`@modelcontextprotocol/server`) is the current stable release, that v1 gets only bug and security fixes, and that `npx @modelcontextprotocol/codemod@latest v1-to-v2 .` migrates the project. After that, work proceeds on v1 unless the user requests migration.